**The document-critique template: an overview**

Anthropic's claude-plugins-official repository on GitHub includes a playground plugin for Claude Code. A playground is a self-contained HTML file with interactive controls, a live preview and a prompt that the user copies back into Claude. One of the plugin's templates, stored at `plugins/playground/skills/playground/templates/document-critique.md`, covers playgrounds for reviewing text: SKILL.md files, READMEs, specs, proposals, or any other writing that needs structured feedback through an approve/reject/comment workflow.

The screen is divided into three areas. On the left sits the document, on the right a filterable list of suggestions, and along the bottom a prompt output area with a Copy Prompt button.

*The document panel* shows the full text with line numbers. A line that has a suggestion carries a colored left border whose color reports the status: amber while pending, green once approved, and red with reduced opacity once rejected. When the reviewer clicks a suggestion card, the document scrolls to the relevant line.

*The suggestions panel* has four filter tabs, All / Pending / Approved / Rejected, and its header counts the suggestions in each status. Every card gives a line reference such as "Line 3" or "Lines 17-24", then the suggestion text, then the action buttons Approve / Reject / Comment. A card that has already been decided offers Reset. An optional textarea takes the reviewer's own comments.

*The prompt output* is built only from approved suggestions and user comments. It sorts its content into three groups: Approved Improvements, Additional Feedback (items that were not approved but have comments), and Rejected, which is listed for context only. The copy button confirms the action by showing "Copied!".